**How do I make an action completely off-limits in Claude Code auto mode, even if someone tells Claude to do it?**

Put it in `permissions.deny`. A deny rule blocks a matching action before auto mode's classifier, the step that reviews tool calls, is even consulted. The classifier can't override it, and neither can user intent, so asking Claude in conversation to go ahead won't get past it.

This is the firmest of the boundary options. By comparison, `permissions.ask` prompts you before a matching action rather than forbidding it, and a limit stated in conversation can be lost if context compaction removes the message that stated it. Choose `permissions.deny` when the action should never run.